Two developers at a design agency point `ANTHROPIC_BASE_URL` at the same LLM gateway. Theo's Claude Code generates session titles with his main model, while Anika's uses a Haiku model, and neither remembers choosing that.

Both use the Anthropic Messages format, where Claude Code runs background tasks, such as session titles, on the main model. It switches to the default Haiku model when two conditions hold together: `ANTHROPIC_API_KEY` or `apiKeyHelper` supplies an Anthropic Console key, and `ANTHROPIC_AUTH_TOKEN` is unset.

Anika has a Console key in `ANTHROPIC_API_KEY` and no auth token, so she gets the default Haiku model. Theo has `ANTHROPIC_AUTH_TOKEN` set, so his background tasks stay on the main model. These rules apply unless `ANTHROPIC_DEFAULT_HAIKU_MODEL` pins a model, so setting that variable to the same value on both machines makes them match.